The support bot for a bicycle retailer runs on a low-cost model that can ask a smarter model how to approach tricky warranty questions. The developer wants no more than two such check-ins for any one request, and a sentence in the prompt feels too loose as a limit.

The bot uses the advisor tool (beta), a server-side Claude API tool in which the request's model, the executor, consults a higher-intelligence advisor model mid-generation. The optional `max_uses` field on the tool definition caps the number of advisor consultations, counted per request:

```json
{
  "type": "advisor_20260301",
  "name": "advisor",
  "model": "claude-opus-5-6",
  "max_uses": 2
}
```

If the cap is exceeded, the `advisor_tool_result` block's `content` is an error object whose `error_code` is `max_uses_exceeded`.